Turning research findings into briefings ready for executives is handled, in the research-agent demo of Anthropic's GitHub repository anthropics/claude-agent-sdk-demos, by a dedicated skill. Its description says it activates automatically when the user mentions "executive", "briefing", "C-suite", "board", "leadership" or "presentation". The skill is called executive-briefing, and its instructions live in the file `research-agent/.claude/skills/executive-briefing/SKILL.md`.